**Is reading sessions throttled as tightly as creating them?**

*We poll session status from a monitoring job and also spin up new agents and vaults. One shared ceiling?*

Claude Managed Agents (beta) splits requests on Agents, Sessions and Vaults into two groups, each limited per organization:

| Group | Requests per minute |
|---|---|
| Create operations | 300 |
| All other operations | 600 |

Your polling, for example `client.beta.sessions.retrieve` in Python, falls in the 600 group. Calls like `client.beta.agents.create` and `client.beta.vaults.create` fall in the 300 group. Neither group has a max-concurrent limit listed.

The scope is the whole organization, so other teams' traffic shares those figures. Environments aren't part of either group; they have a lower limit of 60 requests per minute with 5 concurrent.